**Q: Why are ledger entries in `/math-proof:siege` limited to one sentence?**

Because the ledger never gets compressed. The siege skill, part of the math-proof plugin for Claude Code, works on a hard mathematics problem in rounds run by a judge sub-agent. The judge keeps a numbered ledger of claims marked PROVED, REFUTED or OPEN, and the skill's plan brief tells it to keep every line to one sentence. The stated reason is that the full ledger is carried verbatim into every later round and into the final proof assembly. The running summary is rewritten from scratch each round, while ledger lines are only appended. The brief calls the ledger "the one memory of this attempt that cannot fold away."